**My orchestrator has no instructions about handing off work. Am I leaving savings on the table?**

Anthropic's coding benchmark of October 21 to 23, 2026 found little difference. It ran Claude Opus 5.5 as orchestrator with Claude Haiku 5.5 subagents on Claude Managed Agents, both at `medium` effort, across 134 repository tasks. With a 113-word delegation prompt as the orchestrator's system prompt, 67.9% of attempts passed at $3.27 USD per attempt, or $4.81 USD per passed attempt. With no added prompt, 68.8% passed at $3.35 USD per attempt, or $4.86 USD per passed attempt. The prompt lowered cost by eight cents per attempt, and the pass rate was 0.9 percentage points lower. A further configuration with a longer prompt was not reported.